**Can Claude tell me who's signed off on my Zip purchase request and what it's still waiting on?**

With the Zip plugin from the Claude Marketplace, it can. The plugin connects Claude to your account on Zip, the procurement platform, and its listing covers this case: you can check the status of purchase requests, see who has approved them, and find out what is still pending. It helps from the approver's side as well, since you can review your own pending approvals. A requester might ask which approvals a request has collected so far, while a manager might ask what is sitting in their own queue. Both answers draw on the user's own data and Zip permissions.